**Return value of Archive Deployment**

Archive Deployment, the beta Claude API endpoint at `POST /v1/deployments/{deployment_id}/archive`, responds to a successful call with HTTP status 200. The response body is a `BetaManagedAgentsDeployment` object. That object describes a Claude Managed Agents deployment, meaning a configured instance of an agent bound to an environment, credentials, initial events and an optional schedule.